# Moving from the Zoom UI Toolkit to the Raw Video SDK: What Stays and What Changes

The Zoom Video SDK UI Toolkit is a ready-made interface built on top of the Zoom Video SDK. For teams that outgrow it, the pre-built video UI guide in the Zoom plugin (partner-built, in Anthropic's knowledge-work-plugins repository) describes a migration to the raw SDK and points to the plugin's zoom-video-sdk skill for the full migration guide.

| Part of the app | With the UI Toolkit | After migrating |
|---|---|---|
| Interface | Pre-built components | Custom UI replaces the toolkit |
| JWT generation | Backend endpoint | Kept as it is |
| Session/token architecture | Already in place | The same |

The backend carries over. Its job is to sign a JWT, the token a user presents to join a session, using the Video SDK Secret. The guide's security rules for that work are to keep the secret out of frontend code entirely, to create tokens server-side every time, to confirm who the user is before issuing one, to set a suitable expiry (1-2 hours is typical), and to serve production over HTTPS. Its sample payload sets a two-hour lifetime:

```typescript
exp: Math.floor(Date.now() / 1000) + 7200 // 2 hours
```

The frontend is where the change happens. As long as the toolkit remains in the app, the guide attaches two warnings to it. The file `videosdk-zoom-ui-toolkit.css` has to be imported, or the components render without styling. And `destroy()` must always be called when the hosting component unmounts, to prevent memory leaks.